Every turn of a ferry operator's timetable agent resends the same instructions, the same tool list and a growing run of results. The developer wants that repeated content reused and needs to know where to mark it.

Prompt caching does this, using `cache_control` breakpoints, with a limit of four. In a loop built on Claude's computer use tool they are placed as follows:

- One goes after the system prompt and tool definitions.
- Up to three go on the most recent turns, one on each turn's last `tool_result` block.

The turn-level breakpoints move forward every turn, so at turn 12 they sit on turns 10, 11 and 12.

Claude often issues several calls in a single turn, known as a batch action. Marking several results inside one batch wastes breakpoints: they act as one, while each still counts toward the four. A click-type-screenshot batch gets a single marker on its final result.